Field technicians for a solar-panel installer dictate site notes, and a dashboard shows the JSON report arriving bit by bit. The streaming call passes a schema dictionary, worked for months, and fails with `TypeError` after the `anthropic` Python SDK went from 0.x to 1.x.

Three helpers changed this way: `messages.stream()`, `messages.count_tokens()` and `beta.messages.stream()`. In 0.x their `output_format` argument took a dict as well as a type. In 1.x a dict or TypedDict in that position raises `TypeError`, and the schema travels in `output_config` under the `"format"` key.

```python
# 0.x
with client.messages.stream(..., output_format={"type": "json_schema", "schema": report_schema}) as stream:
    message = stream.get_final_message()

# 1.x
with client.messages.stream(..., output_config={"format": {"type": "json_schema", "schema": report_schema}}) as stream:
    message = stream.get_final_message()
```

`report_schema` is the installer's own schema dict. A call that passes a type instead, such as a Pydantic model class, keeps `output_format` and needs no change.